For financial reporting inside Claude, one marketplace plugin lists a group of five tools with "report" in the name. Three of them begin with a verb: `describe_report`, `configure_report` and `run_report`. The other two begin with the word itself: `report_catalog` and `report_filter_values`. These five are the reporting tools of QuickStart, the plugin listed in the Claude marketplace as "AI-powered accounting".